**Q: Am I right that in the Playground plugin for Claude, Document Critique is the template with approve and reject actions, while Concept Map is more for teaching?**

Yes, that matches how the Playground plugin's marketplace listing describes them. The plugin generates interactive single-file HTML explorers, called playgrounds, from six built-in templates. Document Critique is the one for review workflows with approve/reject actions. Concept Map is the one for knowledge mapping and educational tools, so it covers mapping out knowledge as well as teaching material. A sample prompt in the listing that fits the second use is "make an interactive concept map for machine learning fundamentals".